**The pre-flight size check fails before the real call**

Consider an agent on Claude Haiku 5.5 that re-renders its system prompt each turn, measures request size first, and has `prefix_mismatch_behavior` set to "error". The changed prompt no longer matches what earlier thinking blocks were bound to, and the 400 shows up during measurement, before any `/v1/messages` call. It is the identical rejection, sometimes with the unpublished `anthropic-thinking-prefix-mismatch` header, which code must not depend on. The cause is that the Claude API's `/v1/messages/count_tokens` endpoint runs the preserved-thinking conversation check too.